**We can't refactor our legacy Claude integration this quarter. Is there a way to keep sending `output_format` for now?**

There is. Include the beta header `structured-outputs-2025-11-13` on each request, and the Claude API lets you keep using `output_format`, the field that held the JSON schema during the structured outputs beta. Leave the header off and a request containing `output_format` fails with a 400 error.

Keep in mind that `output_format` is deprecated. Its replacement, `output_config.format`, works without a beta header, so move the schema there when you get to the refactor. One extra catch applies to the Anthropic Python SDK v1.0 and later: a schema dictionary passed as `output_format={...}` raises a `TypeError`, so it belongs in `output_config`.